Deshawn is studying for an electrician's licensing exam with Free Claude.ai. After each session he copies the questions and answers into a notes file, because he assumes the chat disappears when he closes the browser tab.

The copying isn't needed just to look back at earlier sessions. On Anthropic's consumer offerings, for example Free Claude.ai or the Claude Pro plan, prompts and conversations remain available in the user's dashboard, so Deshawn can see his conversation history there.

He also controls what stays. When he has finished with a practice session, he can delete that conversation. It is removed from his history immediately and automatically deleted from Anthropic's back-end within 30 days, so he should copy out anything he wants to keep before deleting.